**Personal Claude Code preferences for all your projects**

Suppose you have `website/`, `api/` and `acme-app/` on one computer and want the same theme, editor mode, default model and personal permission rules whenever you start Claude Code in any of them. Put those preferences in the user settings file, `~/.claude/settings.json`, under your home directory. All three folders then get them. A teammate working in their own clone of `acme-app/` is unaffected, and so is a cloud session started on `acme-app/`.